A debugging agent reasons through several theories about a memory leak. After its long history is automatically summarized, it retries a fix it had already ruled out.

Under threshold compaction (beta on the Claude Messages API, header `compact-2026-01-12`), older context is replaced by a summary in a `compaction` block. Thinking blocks from before that block are not carried forward, which leaves the summary as the model's only record of the earlier work. Custom `instructions`, which fully replace the default summarization prompt, should say what to retain:

```python
context_management={
    "edits": [
        {
            "type": "compact_20260112",
            "instructions": "Preserve attempted fixes, their results, and next steps.",
        }
    ]
}
```

This Python argument has a limit. With custom `instructions`, some models, including Claude Opus 5.6, summarize from the visible conversation alone. If the needed details exist only in earlier thinking blocks, keep the default prompt.